Since moving her client to Model Context Protocol (MCP) version 2026-07-28, Esther sees no diagnostic output from the server. Her code used to call `logging/setLevel` to turn it on.

That RPC has been replaced by an optional key in each request's `_meta` (metadata) field, `"io.modelcontextprotocol/logLevel"`. A client opts in to log messages for a request by explicitly setting a level there. If the key is absent, the server MUST NOT send any `notifications/message` notifications for that request, which explains the silence.

```json
{
  "_meta": {
    "io.modelcontextprotocol/protocolVersion": "2026-07-28",
    "io.modelcontextprotocol/clientCapabilities": {},
    "io.modelcontextprotocol/logLevel": "debug"
  }
}
```

Esther adds the key to each request she wants to troubleshoot. She records in her notes that the key is itself deprecated as of protocol version 2026-07-28 (SEP-2577), though it remains in the specification for at least twelve months.